Drawing a straight line between a Claude model's scores at its two extreme effort levels assumes that quality climbs steadily in between. Measurements contradict that in some cases: one model family did better at medium than at high, and one curve bent at a point that the two ends could not reveal. That bend is a knee, and overlooking it is the weakness of endpoint sampling. Effort curves are per model family and are sometimes non-monotonic.